**Organization sign-in enforcement in Claude Code 2.1.247**

Organization sign-in enforcement in Claude Code changed in version 2.1.247. It now makes Claude Code exit at start when the administrator's managed settings cannot be read. The presence of other settings does not prevent the exit: it happens even if host-supplied settings or per-user Windows registry settings exist on the machine.